A release coordinator at a logistics company, Tomasz, is planning the next version of a warehouse scanning app. His testers work in the Qase Test Management Platform, and his own job touches more than individual tests: he also follows the plans, the environments and the milestones. Before he suggests connecting Claude to that platform, he asks whether a connection would cover those parts or only test cases.

The Qase Test Management plugin on the Claude marketplace answers this in its listing, which says: "Manage test cases, runs, plans, suites, environments, and milestones." By the listing's account, six kinds of item can be managed in the Qase platform, and the three that Tomasz follows are among them, alongside test cases, runs and suites.

He can add the plugin through the "Add to Claude" link at claude.com/marketplace/plugins/qase-test-management.